**If a telemetry destination shows `traces.enabled` as false in the Anthropic Terraform provider, its other settings have been wiped, right?**

No, they are kept. In the provider's `anthropic_telemetry_destinations` data source, `items.traces.enabled` is a read-only Boolean that says whether the destination receives traces, and a destination whose `enabled` is false keeps its other settings. A false value therefore tells you that traces are not going to that destination, and it does not mean that the rest of the configuration was removed. The attribute belongs to each item's `traces` block, alongside `content_mode`, `endpoint_url` and `max_content_bytes`.